While reviewing a pull request for a gardening-advice app, a senior engineer asks whether a header is missing. The change tells Claude mid-chat that a frost warning has started, by adding a `system` entry to the message list, and she assumes that something so unfamiliar needs an opt-in.

No beta header is required. Mid-conversation system messages in the Claude API, which are operator instructions appended to `messages` as `{"role": "system", ...}`, go through the ordinary `client.messages.create` method of the Anthropic Python SDK.

```python
response = client.messages.create(
    model=MODEL_ID,
    max_tokens=16000,
    messages=history + [
        {"role": "user", "content": user_message},
        {"role": "system", "content": "Frost warning active tonight."},
    ],
)
```

The real condition is model support. `MODEL_ID` must be a model that accepts the feature; otherwise the API returns a 400 with `role 'system' is not supported on this model`. The entry also cannot be `messages[0]`.